**Field reference: the `usage` object after a server-side fallback**

Server-side fallback (beta, on the Claude API and Claude Models on Google Cloud, Anthropic managed) retries a refused request on another model. Token counts in its responses appear at two levels.

**Top-level `usage`.** These counts cover one attempt only, the one that produced the returned message. Tokens from different models are never summed here.

**`usage.iterations`.** This array records each attempt. An entry holds six fields:

| Field | Declined attempt (example) | Answering attempt (example) |
| --- | --- | --- |
| `type` | `"message"` | `"fallback_message"` |
| `model` | `"claude-fable-5"` | ID of the model that answered |
| `input_tokens` | 535 | 412 |
| `output_tokens` | 0 | 264 |
| `cache_read_input_tokens` | 0 | 0 |
| `cache_creation_input_tokens` | 0 | 0 |

For this example the top level shows 412 input tokens and 264 output tokens, the same as the right-hand column. The 535 tokens appear only in the array.

**`trigger.category`.** An entry in `usage.iterations` is not proof of a charge, because a declined attempt lists its tokens whether it is billed or not. The refusal's category is in `trigger.category`, on the `fallback` block that comes after the declined attempt. The category matters for an attempt that declined before any output, such as the `claude-fable-5` entry above, which is billed only in the billed categories.

**Cache fields on the fallback entry.** Fallback credit has no field of its own in these entries, and you don't request it. The API applies it, and the fallback attempt's entry shows it as cache reads where cache writes would otherwise be. The amount can be zero, and a turn served by sticky routing (which skips the first model on a later turn) receives no credit.